A home-improvement Q&A kiosk guesses whether Claude declined a question by searching the reply for words like "sorry" and "can't". The guess misfires often, and the log never says why a question was turned down.

The Claude API reports this in structured form. When a response's `StopReason` is `"refusal"`, the response also includes `StopDetails`, which carries a `Category` and an `Explanation`. Anthropic's C# SDK reads them like this:

```csharp
if (response.StopReason == "refusal" && response.StopDetails is { } details)
{
    Console.WriteLine($"Category: {details.Category?.Raw()}");
    Console.WriteLine($"Explanation: {details.Explanation}");
}
```

The pattern `is { } details` enters the block only when `StopDetails` is present, and `?.Raw()` reads the category's raw value while tolerating a null `Category`. The kiosk can drop its keyword search, branch on the stop reason, and log both fields.